Four things describe an MCP-connected agent in Claude Managed Agents (beta): its label, its model, the MCP (Model Context Protocol) server it declares, and its tools. Server credentials are not among them, since a vault holds those. In the TypeScript SDK the four become the arguments of `client.beta.agents.create`, a call that belongs in setup so that the agent ID can be stored and reused.

```typescript
const agent = await client.beta.agents.create({
  name: "MCP Agent",
  model: "claude-opus-5-6",
  mcp_servers: [{ type: "url", name: "my-tools", url: "https://my-mcp-server.example.com/sse" }],
  tools: [
    {
      type: "agent_toolset_20260401",
      default_config: { enabled: true, permission_policy: { type: "auto" } },
      configs: [
        { name: "web_fetch", enabled: false },
        { name: "web_search", enabled: false },
      ],
    },
    { type: "mcp_toolset", mcp_server_name: "my-tools" },
  ],
});
```